Managing development branches in Supabase through Claude involves six operations, each with its own tool. Creating and listing use `create_branch` and `list_branches`, merging and rebasing use `merge_branch` and `rebase_branch`, and resetting and deleting use `reset_branch` and `delete_branch`. This set of six comes with the Supabase connector in the Claude marketplace.